**Q: The Role dropdown on the Claude for Government Users page refused my change. Why?**

The dropdown rejects any change that would violate one of four safeguards in Claude for Government:

1. Nobody can change their own role.
2. An Owner can move people between User and Owner, but cannot grant or remove Primary Owner, the role that has every Owner ability plus control over the Primary Owner role and Primary Owners' seat tiers.
3. The organization's only active Primary Owner cannot be demoted. Promote a second person to Primary Owner first, and then demote the original.
4. A deactivated user cannot be promoted to Primary Owner. Reactivate the account, then promote it.

Compare what you attempted, and the role you hold, against that list to find the one that applies.